A chart on Wei's operations dashboard counts age checks among users in his company's Claude organization. The line shows activity in the past and then drops to zero, and he has spent an hour hunting for a bug in his import job.

The flat line has a simpler cause. The chart counts `age_verified` activities, meaning a user's age was verified, from the Compliance API endpoint `GET /v1/compliance/activities`. That activity type is retired: the feed no longer records age verifications. Activities of this type that were recorded earlier are still returned, which is why the older part of the chart remains filled.

Wei labels the chart as historical and removes the alert that fired on zero new events. He leaves the `age_verified` case in his parser, because paging back through older activities can still bring up such records.